**`issuer`, `authorizationUrl` and `tokenUrl` in `inferenceGatewayOidc`**

`issuer` is the HTTPS issuer with OIDC discovery in the Claude Desktop on 3P `inferenceGatewayOidc` object (deprecated, still working). Enter the identity provider's discovery URL without `/.well-known/openid-configuration`, and end it with a slash if the `issuer` value inside the discovery document ends with one. As an alternative, set the HTTPS endpoints `authorizationUrl` and `tokenUrl`, which are used together when no issuer is set.

```json
"inferenceGatewayOidc": {
  "clientId": "<client-id>",
  "issuer": "https://login.microsoftonline.com/{tenant-id}/v2.0"
}
```